**Q: How can I see what's in a GEO study before committing to a download?**

The nextflow-development skill in Anthropic's bio-research plugin has a script, `sra_geo_fetch.py`, whose `info` subcommand retrieves a GEO study's metadata ahead of any download:

```bash
python scripts/sra_geo_fetch.py info <GEO_ID>
python scripts/sra_geo_fetch.py info GSE110004
```

The output gives the study title and summary, the organism along with an auto-suggested genome, the number of samples and runs, the data types present (RNA-Seq, ATAC-seq, etc.), an estimated download size, and a suggested nf-core pipeline. This is Step 1 of the skill's GEO/SRA data acquisition workflow.